# Decision Guide: Which Zoom App Type and Setup for RTMS?

RTMS, Zoom's WebSocket stream announced by webhook events, is available for Zoom Meetings, Webinars, Video SDK, Contact Center and Phone. This guide follows the RTMS webhooks reference in the partner-built Zoom plugin (anthropics/knowledge-work-plugins). The product decides the app type and event names; the WebSocket protocol is the same for all five once connected.

**Streaming meetings or webinars?** Use a General App with OAuth credentials. In Zoom Marketplace, open the app settings, go to Features → Access, enable Event Subscription and click Add Event Subscription. Enter the webhook endpoint URL, search "rtms", select the events, and finish with Done and then Save.

**Webinars in particular?** Keep the meeting scopes and add four more: `webinar:read:webinar_audio`, `webinar:read:webinar_video`, `webinar:read:webinar_transcript` and `webinar:read:webinar_chat`. They cover webinar audio, video, transcripts and chat messages respectively.

**Streaming Video SDK sessions?** Use a Video SDK App, which authenticates with SDK Key/Secret credentials instead of OAuth scopes. From that app's settings in Zoom Marketplace, add an Event Subscription covering `session.rtms_started` and `session.rtms_stopped`.

**Working with Zoom Contact Center?** A Contact Center App is the listed app type, and its events match `contactcenter.rtms_*`.

**Working with Zoom Phone?** A General App is the listed app type, and its events match `phone.rtms_*`.

For Contact Center and Phone, consult Zoom's docs for the payload ID, the field that identifies what is streamed, because the plugin's reference defers to them. It links the event reference at https://developers.zoom.us/docs/rtms/event-reference/ and the RTMS docs at https://developers.zoom.us/docs/rtms/.